Monthly totals of Zoom meetings, meeting minutes and participants can be built from the daily report endpoint of the Zoom Reports API. The Zoom plugin's minutes-calculation guide requests it with a year and month, then sums the `meetings`, `meeting_minutes` and `participants` fields across the `dates` array. The caller gets those totals together with the day-by-day breakdown. This is the work of `getDailyUsageSummary(year, month)`.

```javascript
const response = await axios.get(
  'https://api.zoom.us/v2/report/daily',
  {
    params: { year, month },
    headers: { 'Authorization': `Bearer ${accessToken}` }
  }
);
```